Months ago, Daniel's engineering firm disabled web browsing in the Claude desktop app during its Enterprise rollout. Leadership now wants it available, and Daniel expects staff to discover it once he flips the switch.

The setting controls Claude's built-in browser, which runs in the desktop app's side panel. On Team and Enterprise plans, changing it for the organization takes three steps:

1. Sign in to Claude as an Owner or Primary Owner.
2. Go to **Organization settings > Capabilities**.
3. Find **Built-in browser** and turn it on or off.

Daniel needs one more item in his plan. On Enterprise plans, users aren't notified automatically when the built-in browser is turned on, so he has to tell them through the firm's internal channels, such as the staff newsletter he already sends.